A travel-booking company has agreed to spend a set amount with Anthropic and has also collected some credits. Its finance chief, Samir, hears that engineering wants to adopt a model-routing service. He asks whether Claude usage through it can draw on the existing agreement, and whether the service's own fee would land on the same invoice.

Ramp Router's Claude Marketplace listing covers both points under linked billing (beta), which lets a Claude Platform organization that Anthropic bills directly be linked in Ramp Router. Anthropic bills the Claude usage there, and the customer can use an existing Anthropic commitment or pay as you go. Two limits apply: "Some credits can't be used," and any subscription that Ramp Router charges is billed separately. Samir therefore plans to apply the commitment, avoids counting on the credits, and budgets a separate line for any Ramp Router subscription.